**Q: Uploaded a skill in the Claude for Government admin portal. How do I know it actually works for members?**

Test it from the member's side. Open Claude Desktop as a member. If you set the install behavior to **Members choose**, which offers the plugin to members rather than installing it for them, install the plugin that holds the skill. With **Auto-install**, the plugin installs on members' Claude Desktop without them doing anything.

Then give Claude a task that the skill should match, and confirm that Claude uses the skill. The same check applies whether you added the skill on its own or as part of a plugin package on the **Plugins** card.